**Six kinds of advisor tools, reachable from Claude**

Meeting capture, estate tools, financial planning software, portfolio reporting, custodians and CRM systems are all tools that financial advisors rely on. Anthropic released new connectors that bring each of these categories into Claude, drawing on providers advisors already use. Those connectors form one half of Claude for Financial Advisors; the other half is a set of workflow skills that use the connected information.